A manager at a logistics firm wants to thank the twelve people who got a warehouse move done on time. Printed certificates seem right, but she wonders whether a tool for making them is aimed only at schools and children's sport.

The Claude marketplace listing for Certificate Maker, a plugin that turns a list of names into printable certificates, names four kinds of group it is for: "a sports club, a class, a course or a team at work." Her warehouse crew falls under the last of these, so the workplace is one of the intended settings alongside clubs and classrooms.

What these groups have in common is a list of people who each need their own page. Certificate Maker produces one finished page per person, all in one design, with the reason, the date and lines to sign on.